Before any C# code can talk to Claude through Anthropic's own library, the project must meet one requirement, which is .NET Standard 2.0 or later. With that in place, the developer pulls the library from NuGet by running `dotnet add package Anthropic`. What gets installed is the Anthropic C# SDK, a client for the Claude API in .NET applications that includes `IChatClient` integration.